**Worked example: a first session with the Tinysend plugin**

Consider a person who wants to run a newsletter about gardening. On the Claude marketplace they find Tinysend, a plugin made by system operator that lets a person write, send and follow their tinysend newsletters. They notice that its developer tier is Verified, the label for plugins from developers whose identity Anthropic has verified, and they add it to Claude. The steps below match each request to the skill whose description fits it.

1. The person connects tinysend for the first time and asks, "What can this do?" Both circumstances call for tinysend-onboarding, which is meant for a first connection or for a question about what tinysend can do. That skill tells Claude to find the newsletters the connection may use and to say what sending does.
2. Suppose no newsletters turn up. For that case, tinysend-onboarding directs Claude to offer to start one.
3. Next the person asks for a draft of a first issue and then wants it edited. Writing and editing drafts belong to tinysend-newsletters, the skill intended for when someone asks about their newsletters.
4. They have a list of readers to bring in. The same skill covers importing subscribers, as well as adding or removing them.
5. With the draft finished, they ask for the issue to go out. Sending an issue is also a tinysend-newsletters task.
6. Later they ask how the issue did, which tinysend-newsletters covers under reading how newsletters and issues performed.